**Is prompt wording the only thing `/claude-api hillclimb` edits? I always assumed eval tuning meant rewriting the system prompt over and over.**

The system prompt is one lever among several. A hillclimb (run the eval, read the failures, change something in the Claude app, run again) can iterate on any of these:

- the system prompt
- a skill or instruction file that the agent reads
- tool descriptions
- model choice or API parameters such as `effort`, `thinking` and `max_tokens`
- the agent loop or harness code itself

You can also open all of them together and allow whatever moves the target metric. The workflow asks for your choice before the loop starts, and the recorded answer defines what gets edited each round. It asks separately which parts are off-limits.